# How to prepare a scripted `claude -p` run on a fresh machine

The `-p` flag runs Claude Code non-interactively. On a newly created machine, four environment variables shape how such a run starts and what it leaves behind. Export them before launching `claude`:

```bash
export CLAUDE_CODE_SYNC_PLUGIN_INSTALL=1
export CLAUDE_CODE_SYNC_SKILLS=1
export CLAUDE_CODE_STARTUP_FAILURE_RESULTS=1
export CLAUDE_CODE_SKIP_PROMPT_HISTORY=1
```

1. **Wait for plugins.** By default a `-p` run installs plugins in the background, so they may be missing on the first turn. With `CLAUDE_CODE_SYNC_PLUGIN_INSTALL=1`, Claude Code holds the first query until installation completes.

2. **Fetch account skills.** `CLAUDE_CODE_SYNC_SKILLS=1` downloads the skills enabled for your claude.ai account and works only with claude.ai authentication. If the machine hasn't synced skills before, the `-p` run also waits for the skill list, for up to `CLAUDE_CODE_SYNC_SKILLS_WAIT_TIMEOUT_MS` milliseconds (default 5000). Terminal sessions signed in with a claude.ai account sync these skills without the variable, and using it in an interactive session requires v2.1.323 or later.

3. **Get startup failures in the output stream.** Some startup failures end with nothing but stderr text. When the session starts with `--output-format stream-json`, `CLAUDE_CODE_STARTUP_FAILURE_RESULTS=1` makes Claude Code write a result message that names why it refused to start. This requires v2.1.274 or later.

4. **Skip the session record.** An ephemeral scripted session often has no use for its own history. `CLAUDE_CODE_SKIP_PROMPT_HISTORY=1` stops Claude Code from writing prompt history and session transcripts to disk. It works in `-p` runs, and equally in interactive and Agent SDK sessions.